Five minutes is how long a Claude API prompt-cache entry lives by default, and the shortest form of the breakpoint marker requests exactly that: `"cache_control": {"type": "ephemeral"}`. The other available lifetime is one hour, which takes one more key, `"ttl": "1h"`. This system block asks for the longer time to live (TTL):

```json
"system": [
  {"type": "text", "text": "<large shared prompt>", "cache_control": {"type": "ephemeral", "ttl": "1h"}}
]
```